An eval for a Claude API application may already have been checked while it was written or when it was handed over, yet that earlier pass does not settle the matter. It is reviewed once more when the first full paid pass is about to start, and once more when the first round of a hillclimb (repeated improvement against the eval's score) is about to begin. The instrument for both reviews is the eval health checklist.